**`claude://code/new`**

`claude://code/new` is the deep link that opens Claude Code inside Claude Desktop on macOS, Windows, and Linux. The composer, where the request is typed, is prefilled from the link's parameters. The link is meant for "Open in Claude Code" buttons in your own tools.

```
claude://code/new
claude://code/new?q=Fix%20the%20failing%20test&folder=%2FUsers%2Fme%2Frepo
```

In the longer example, `q` prefills "Fix the failing test" and `folder` proposes `/Users/me/repo` as the working directory. Values must be URL-encoded, and Claude Desktop always asks the user to confirm the folder before using it.